`/customer-context` and `/pipeline-management` are the two skills that anchor Anthropic's internal sales team plugin for Claude Cowork. `/customer-context` pulls a 360-degree account view in about 90 seconds across the plugin's connected sources, which are Salesforce, Intercom, Gong, Google Calendar, Gmail, Google Drive and BigQuery. `/pipeline-management` surfaces at-risk deals, forecasting guidance and progression recommendations. Anthropic described both skills in its June 5, 2026 article about the plugin's builder, Jared Sires.